Three steps get a plain-text file from disk into the Claude Files API with Go. First, `os.Open` produces a reader for the file. Second, `defer f.Close()` arranges for the handle to be released. Third, the reader is labeled with a name and content type by `anthropic.File` and sent off. That last step is `client.Files.Upload`, used with no beta header on Claude API Go SDK 1.65.0 or newer.

```go
f, _ := os.Open("./upload_me.txt") // step 1
defer f.Close()                    // step 2

// step 3
meta, err := client.Files.Upload(ctx, anthropic.FileUploadParams{
    File: anthropic.File(f, "upload_me.txt", "text/plain"),
})
```